Next week the registrar at a community college must show her dean a proposal for speeding up transfer credit reviews. She wants to know what she would have in hand if she asked Claude to work through the problem. The process-optimization skill in Anthropic's Operations plugin, which analyzes existing business processes and recommends improvements, defines its output in one sentence: "Produce a before/after process comparison with specific improvement recommendations, estimated impact, and an implementation plan."

The deliverable is therefore a comparison of the process before and after the changes, accompanied by three things: specific recommendations, an estimate of their impact, and a plan for carrying them out. To get it, she uses the Operations plugin in Cowork, Anthropic's agentic desktop application, or in Claude Code, and describes the slow review process that she wants to fix.